**Spend limit increase request endpoints (Claude API)**

Spend limit increase requests have four operations among the Claude API's beta Organization endpoints. The list operation returns requests with the most recent first, and the get operation retrieves one by its `spend_limit_increase_request_id`. The remaining two act on a request that is pending: a `POST` ending in `/approve` approves it, and a `POST` ending in `/deny` denies it.

```
GET  /v1/organizations/spend_limit_increase_requests
GET  /v1/organizations/spend_limit_increase_requests/{spend_limit_increase_request_id}
POST /v1/organizations/spend_limit_increase_requests/{spend_limit_increase_request_id}/approve
POST /v1/organizations/spend_limit_increase_requests/{spend_limit_increase_request_id}/deny
```